The head of a small talent team is nervous about connecting an assistant to the hiring system. He pictures it opening records a junior recruiter isn't allowed to see, or moving an applicant forward and pinging an interviewer without anyone having asked for that.

The marketplace listing for the Greenhouse plugin for Claude addresses each worry. According to the listing, reads respect the user's Greenhouse permissions, so what the plugin reads follows what that person's access allows. The plugin's skills, its individual workflows, preview each write or nudge and wait for the user's yes before going ahead. A write here means a change such as a note or a stage move. Nudges are sent only through the user's own chat or email tool.